**Q: A teammate sees long permission rule warnings in the terminal when starting Claude Code interactively, while I only get a short line under the banner. Same settings. Why?**

Compare your versions. Before v2.1.305, an interactive Claude Code session printed the full "matches no known tool" and "is not matched by file permission checks" warnings on stderr, for example:

```text
Permission deny rule "Bsh" matches no known tool — check for typos.
```

From v2.1.305, an interactive session shows a row below the startup banner instead:

```text
⚠ Deny rule Bsh matches no tool · check for typos
⚠ Deny rule Write(docs/**) never matches · use Edit(docs/**)
```

The rows cover deny and ask rules. For path rules such as `Write(docs/**)`, the full warning goes to the debug log. Non-interactive mode with text output prints the longer forms on stderr.